**I'm building the receiver for Claude Managed Agents webhooks. What kind of request shows up, and how do I know Anthropic sent it?**

Each delivery is a POST from Anthropic to your endpoint, and it is HMAC-signed, which is what lets you check that it is authentic. The endpoint has to be HTTPS, and you register it in the Console.

The deliveries report session state transitions. Expect a thin payload that contains IDs only, so design the handler around identifiers and not around full event bodies. When the handler needs to see what happened in the session, read the events separately, for example with the paginated `GET /v1/sessions/{id}/events` endpoint or `client.beta.sessions.events.list()` in the Python SDK.